# Troubleshooting: four situations that Claude Code 2.1.333 addressed

Each entry describes something added in Claude Code 2.1.333 (November 30, 2026). Check the installed version with `claude --version` before relying on it.

**A request through the Claude apps gateway returns 429, and you need to know whether a spend limit caused it.**
Inspect the error body. The release added this field to the 429 returned when a user has reached their spend limit:

```text
error.details.error_code: spend_limit_reached
```

**A slow PowerShell parser and its retry run at the same time.**
Set the environment variable that the release introduced:

```text
CLAUDE_CODE_DISABLE_POWERSHELL_PARSER_OVERLAP=1
```

With it, the slow parser is stopped before its retry starts, so the two don't run together.

**A subagent on a self-hosted runner is told that earlier file changes may be gone.**
This is a one-time notice added in 2.1.333. It goes to a subagent that a new Claude Code process resumes, on any runner, and it concerns file changes that were made earlier and not pushed.

**One agent in a workflow should stop, but the others are doing useful work.**
The release gave Claude the ability to stop one running agent of a workflow while the others continue, so the rest of the workflow does not have to end with it.